Any language model can be paired with the Android automation server Android-MCP, according to the tool's listing in the Claude marketplace. The listing's label for this model independence is "Bring Your Own LLM/VLM," which covers both large language models (LLMs) and vision-language models (VLMs). It appears among the key features claimed for this MCP server, whose job is to connect AI agents with Android devices.